Some podcast episodes come back with show notes that stop mid-sentence. The C# worker that produces them treats the end of its reading loop as success, even when the connection simply closed early.

With Claude Managed Agents (beta), the events decide whether a turn is over. In the C# SDK, two events end it: `BetaManagedAgentsSessionStatusTerminatedEvent`, or an idle event whose stop reason is anything other than `BetaManagedAgentsSessionRequiresAction`. A stream that runs out before either one leaves the turn unfinished, and the client should reconnect without sending the message again.

```csharp
bool done = false;
await foreach (var e in stream.Enumerate())
{
    switch (e.Value)
    {
        case BetaManagedAgentsSessionStatusIdleEvent idle:
            done = idle.StopReason.Value is not BetaManagedAgentsSessionRequiresAction;
            break;
        case BetaManagedAgentsSessionStatusTerminatedEvent:
            done = true;
            break;
    }
    if (done) break;
}
if (!done) throw new IOException("The stream ended before the turn did; reconnect.");
```

Here `stream` is the session's open event stream.